Grant applications keep catching Leila late. She coordinates programs at a nonprofit, and she usually notices on Wednesday that a Thursday submission depends on a thread nobody has answered. Her current defense is a handwritten list that she rebuilds every Sunday night.

Leila already gets morning meeting prep notes in her direct message (DM) with Claude Tag, and she can add a second routine in that same DM. A routine is an instruction she gives once about when Claude should post and what to include. She could write, "Every Monday morning, list my deadlines and open threads that are at risk this week."

On Monday morning, Claude reads her calendar, deadlines and open threads. It then says which items are at risk and why, so she sees the reason beside each item and can decide where to start.